**Moving from the Claude API to Anthropic-managed Google Cloud: do I lose models?**

*We rely on mid-conversation system messages with Claude Mythos 5.2 and Claude Sonnet 5.6. Will both keep the feature after the move?*

Both will. For mid-conversation system messages (system instructions added partway through a conversation), the Claude API and Claude Models on Google Cloud (Anthropic managed) have identical availability, and it covers the Messages API and Managed Agents alike. The thirteen supported models are:

- Claude Fable 5.2, Claude Fable 5.1, Claude Fable 5
- Claude Mythos 5.2, Claude Mythos 5.1, Claude Mythos 5
- Claude Opus 5.6, Claude Opus 5.5, Claude Opus 5, Claude Opus 4.8
- Claude Sonnet 5.6, Claude Sonnet 5.5
- Claude Haiku 5.5